**Q: We have a draft from the clinical-trial-protocol skill in anthropics/healthcare. What still has to happen before we run the study?**

The clinical-trial-protocol skill treats its protocol as preliminary and marks seven items as required before proceeding with a clinical study:

1. Biostatistician review and sample size validation
2. An FDA Pre-Submission meeting (a Q-Submission for devices, a Pre-IND for drugs)
3. IRB (institutional review board) review and approval
4. Engagement of clinical experts and regulatory consultants
5. Legal review of the protocol and the informed consent
6. Site investigator review and input
7. Sponsor completion of all [TBD] items in the protocol

Sample size validation is on the list even though the skill includes its own interactive sample size calculation.